**Q: Why are Temu and Cerebral missing from the starter lists in the S&P Global funding-digest skill?**

The skill's Sector Seed Companies Reference, in anthropics/financial-services, excludes them as seeds (companies that start a sector search) for different reasons. Temu is left out of E-Commerce / Marketplace because its parent, PDD Holdings, is described as a massive public conglomerate whose funding activity is captured via equity markets, not venture rounds. Cerebral is left out of Digital Health because, although it is still operating, it has faced significant regulatory issues. Cerebral's exclusion is conditional: the reference says to include it only if the user specifically requests it.